**Getting a role's skills right away in Claude Cowork**

A user who wants Anthropic's ready-made skills for their role can have them available immediately in Claude Cowork. It takes finding the plugin that fits the work, clicking Install, and approving whichever connectors that plugin relies on. The place to browse the Anthropic marketplace and do this is Customize → Plugins.